# Pull request description: add a "Summarize now" button to the research agent

**What this adds.** Users of our Go research agent can now shorten a long session on request. The button triggers on-demand compaction, a Claude API beta (`compact-2026-09-04` header) in which a request with `"compaction": {"type": "summarize"}` returns a signed summary block rather than a reply.

**When the button is shown.** The agent lets users choose a model, and the chosen model must support the feature. At startup we call the Models API with the beta header and read `Capabilities.Compaction` (`capabilities.compaction` in the API's own spelling).

**When the button is disabled.** It is greyed out while the last `assistant` turn ends in a tool call that has no results yet. The API rejects a compaction request in that state, so the agent sends the tool results first and then enables the button.

**What the request drops.** Starting from the agent's usual parameters, we clear:

* `ContextManagement` (`context_management`), which can't appear on the same request as on-demand compaction.
* `StopSequences` (`stop_sequences`) and `OutputConfig.Format` (`output_config.format`).
* `ToolChoice` (`tool_choice`), when its type is `any` or `tool`.

The last three are output controls. They would accomplish nothing during summarization, and the API rejects them.

**What the request keeps.** The system prompt and tools are identical to those of ordinary turns. An earlier draft removed the tools, but on a model with preserved thinking a mismatch invalidates the thinking in any turns we keep.

**Please review the swap closely.** On models with preserved thinking, a later request without the block invalidates thinking since the swap, plus earlier thinking unless the full history is resent. Summarized messages left after the block invalidate the thinking within them and after them.